**`employment-legal` and `ip-legal`**

`employment-legal`, part of Claude for Legal, adds hire and termination review with jurisdiction-specific flags, worker classification, a leave tracker (FMLA/CFRA/PFL/ADA), internal investigations and policy drafting with state supplements. `ip-legal` adds trademark clearance, FTO (freedom-to-operate) triage, C&D (cease-and-desist) drafting and triage, DMCA takedown and counter-notice, OSS (open-source software) compliance, IP clause review and portfolio tracking. Both plugins produce drafts that an attorney reviews.